**Same task, two places, two events: typing a secret versus sending it**

An admin who types a fresh secret for a Claude Tag Bundle credential into claude.ai ends up with a credential that has a new `id`. A script that sends the fresh secret through the Claude Tag API (beta, for Claude Enterprise organizations only) leaves the `id` as it was. The Activity Feed reflects the difference in the event type. The claude.ai entry appears as `ccr_agent_proxy_credential_rotated`, while the API request appears as `ccr_agent_proxy_credential_updated`. A search for replaced secrets that looks at one type alone misses the other route.